`audiences` entries keep single sign-on tokens from crossing between self-hosted Claude Managed Agents deployments. Give each deployment entries that no other deployment lists, so that it refuses tokens meant for the others. Where deployments separate trust levels, two more rules apply in each one: give a role only to the callers allowed at that level, and set no `default_role`.